Noor takes over Claude administration at a game studio and finds that an automation account has more access than she expected. She wants to see when it was given a custom role, and whether whole groups received roles as well.

The Claude Compliance API feed, `GET /v1/compliance/activities`, has an activity for this. `rbac_role_assigned` records that an admin assigned an RBAC (role-based access control) custom role to a principal, meaning the party that receives the role.

```
GET /v1/compliance/activities?activity_types[]=rbac_role_assigned
```

`role_id` identifies the role, and `principal_id` holds the principal's tagged ID. `principal_type` says what kind of principal it is: account, group, or service_account. Noor looks for service_account entries to trace the automation account, then for group entries. Removals of a role from a principal appear under a different type, `rbac_role_unassigned`.